# Support handbook: who can fix a refused linked billing request

A customer writes in to say that your app stopped answering. Your app uses linked billing on the Claude API, a beta feature of Claude Platform OAuth in which a customer's Claude organization pays for requests that your app sends. Endpoints, parameters and behavior can change during the beta. Before you ask the customer to act, read the status and error from the logs, because several refusals are out of their hands.

**429 `enforced_spend_limit_reached`: escalate internally.** Your own organization has reached the monthly spend cap of its usage tier. The cap that the customer set for your app isn't the cause, so the customer has nothing to change. Someone on your side requests a higher monthly spend cap, or you wait for the next month to begin (UTC). Resending fails, even when you pay for the request yourself.

**403 `permission_error` with no error code: check how your organization pays.** One cause is that Anthropic doesn't bill your organization directly and therefore can't bill customers on your behalf. Customers have to be billed from an organization that pays Anthropic directly.

**503 `overloaded_error`: retry.** The Claude API couldn't confirm that it can bill the customer, so the request was neither served nor charged. The app retries with backoff and waits at least as long as any `retry-after` header says.

**401 `authentication_error` on a customer's access token: engineering first.** The token expired, was replaced by a refresh, or was revoked. The app resends with the newest token or refreshes the OAuth tokens. Ask the customer to link again in only three cases:

- Their user profile shows as **Unlinked**.
- You hold no refresh token for them.
- The refresh returns `invalid_grant`.